**Session thread status events in Managed Agents (beta)**

Four thread status events appear in the Claude API's Managed Agents session event stream:

- `BetaManagedAgentsSessionThreadStatusRunningEvent`: the thread has begun executing.
- `BetaManagedAgentsSessionThreadStatusIdleEvent`: the thread has yielded and is awaiting input.
- `BetaManagedAgentsSessionThreadStatusTerminatedEvent`: the thread has terminated and will accept no further input.
- `BetaManagedAgentsSessionThreadStatusRescheduledEvent`: the thread hit a transient error and is retrying automatically.

Each one is emitted on the stream of the thread it describes. For child threads, it is also cross-posted to the primary stream.